# Questions new users ask about starting a Managed Agents session in PHP

**What is the least I have to do to run Claude Managed Agents from the PHP SDK?**
Two calls, in order. `$client->beta->agents->create(...)` defines an agent, a reusable and versioned object that holds the model, system prompt and tools. `$client->beta->sessions->create(...)` then starts a session, which is one run that points at that agent. Both calls sit in the SDK's `beta` namespace. A session needs an agent that already exists, so agent creation belongs in setup and its ID is stored for later sessions.

**What does the session call need?**
It takes a reference to the agent by ID and version, plus the ID of an environment created earlier with `$client->beta->environments->create(...)`:

```php
$session = $client->beta->sessions->create(
    agent: ['type' => 'agent', 'id' => $agent->id, 'version' => $agent->version],
    environmentID: $environment->id,
    asyncTools: ['type' => 'enabled'],
    title: 'Quickstart session',
);
echo "Session ID: {$session->id}\n";
```

**Why is there a version next to the agent ID?**
Each version of an agent is immutable. An update that changes the agent produces a new version, so the ID and version together name one fixed configuration.

**Where can I see what the session did?**
Each session has a trace at `https://platform.claude.com/workspaces/default/agents/sessions/{session_id}`, where `{session_id}` is the value of `$session->id`.

**My API key belongs to another workspace. Does that link still apply?**
The `default` segment is right only for keys in the Default workspace. For any other key, put the workspace ID in its place.